Before bumping dependencies, the lead of a ferry-ticketing team asks which services need edits: a PHP booking site and a Ruby reporting job both create agents and switch individual built-in tools on or off. For Claude Managed Agents, the answer depends on the language. In Go, Java, C# and PHP, the `configs` list of `agent_toolset_20260401` is a union with one member per tool, and every entry has to be built from that tool's own type. Code written against an SDK in which all tools shared a single config type must therefore change how it constructs entries. The PHP site would write:

```php
BetaManagedAgentsWebFetchToolConfigParams::with(enabled: false)
```

The Ruby job needs nothing new. Python, TypeScript and Ruby dicts and hashes that contain just `name`, `enabled` and `permission_policy` are unchanged.